# Dust with Claude: before and after

Anthropic's case study of Dust, a European startup whose platform lets teams build and run AI agents, reports several paired figures. It refers to "new Claude models" without naming versions, so the model figures describe what Dust observed as Claude's agentic capabilities improved.

| Measure | Before | After |
|---|---|---|
| Sources Claude consulted for one research task | five | fourteen |
| Autonomous tool-calling depth per agent run | 4–5 steps | 8+ steps |
| Tool limits in Dust's execution loop | three per run by default, maximum of eight | up to 24 tool calls per run |
| Cache reads as a share of input tokens | about 30% | 65% |
| AI-written code at Dust | roughly 30% (early 2025) | between 60% and 90%, depending on the engineer |

The rows have different causes. Tool-calling depth, the number of steps in which an agent uses tools on its own, rose with no engineering changes. On research breadth, CTO Stanislas Polu said the new Claude models proactively explored adjacent information and synthesized across sources instead of only answering the question.

The higher tool limit was deliberate engineering. Once Claude could chain many steps accurately, Dust redesigned its loop, because, in Polu's words, "The model would hit the tool limit and produce truncated results."

Cache reads are input tokens served from the prompt cache. Their rise followed Dust's optimization of prompt caching, which also cut input spend by 22% and overall model spend by 18–19%, roughly $10K per day.

The last row covers Dust's own engineers at the time of the case study. That transition happened in weeks instead of months, and Polu described the engineer's role as moving from writing code to directing, reviewing and orchestrating AI-generated output.